Adding more written know-how to a moving company's Claude-based estimator seems harmless, so a manager proposes shipping the new piano-handling instructions straight to customers.

Packaged instructions like these are Agent Skills, and a Skill can make an agent worse by triggering incorrectly, conflicting with other Skills, or giving poor instructions. Evaluation should therefore be required before any production deployment, with approval gates on five dimensions:

- **Triggering accuracy:** it activates for the right queries and stays inactive for unrelated ones.
- **Isolation behavior:** it works correctly on its own.
- **Coexistence:** adding it doesn't degrade other Skills.
- **Instruction following:** Claude follows its instructions accurately.
- **Output quality:** its results are correct and useful.

The moving company's piano-handling Skill goes live after it clears all five gates.